**Q: I'm new to all this. In Anthropic's Agent Battle workshop, what do I actually build, and how does somebody win?**

You configure an agent on Claude Managed Agents. The configuration has four parts: the model, the system prompt, skills, and MCP tools, meaning tools the agent calls over the MCP protocol. Anthropic's cloud runs that agent, and the agent drives a Minecraft bot on your local machine over MCP.

Scoring in Agent Battle is simple. Whoever gets the most diamonds wins. When participants tie on diamonds, the one whose agent used the fewest tokens comes out ahead. Only your best single run counts, so several average runs do not add up to a winning score.